Headline recomputation means deriving the number you will report for an eval directly from its raw rows. Take the per-case `grade` values and calculate the figure yourself, without trusting an aggregate field in the results. For an eval of a Claude API application, this guards against two mixups, mean versus sum and per-rep versus per-case (a rep being one repeated run of a case), both of which produce phantom breakthroughs.